`max_uses`, set on the web search tool in a Claude Messages API request, is a ceiling on searches within a single turn. Typical usage gives a guide to its size: a question about one fact tends to need 1–3 searches, while comparative or multientity research can use 10 or more. A search that fails is still deducted from the allowance, so failures reduce the number of successful searches that fit under the cap.

```json
{"type": "web_search_20250305", "name": "web_search", "max_uses": 3}
```